**I've run plenty of Salesforce integrations. Where do I restrict which objects and fields Claude Tag can touch?**

You do it in Salesforce, on the integration user. The Claude Tag Salesforce connector authenticates through a connected app (or External Client App) whose run-as user is a dedicated integration user. Assign that user a Permission Set scoped to the objects and fields Claude should reach, and that Permission Set defines what Claude can get to.

Read-only is the recommended starting point. Under it, Claude can read records such as accounts, contacts, opportunities, and cases, as far as the Permission Set covers them. Claude updates CRM records only if you grant write access.